One big configuration struct holds everything for a community theater's ticketing-site maintenance bot: model, tool server, tool list, runtime environment and login store. Its Go author now has to work out which value is sent where.

Claude Managed Agents (`client.Beta` in the Go SDK) divides these settings between two calls when an agent uses an MCP server, an external provider of tools.

- `client.Beta.Agents.New` takes `anthropic.BetaAgentNewParams`, carrying `Name`, `Model`, `MCPServers` and `Tools`.
- `client.Beta.Sessions.New` takes `anthropic.BetaSessionNewParams`, carrying `Agent`, `EnvironmentID`, `VaultIDs` and `AsyncTools`.

The agent describes what the bot is and which servers it knows. The session refers to an existing agent, chooses an environment, and attaches vaults, which hold the credentials for those servers. Agents are persistent, so the author runs the first call during setup, stores the agent ID, and keeps only the session call in the request path.